The `running_` flag is how the Zoom plugin's Windows Meeting SDK guide handles stopping and restarting a virtual video source gracefully. When the SDK calls `onStopSend()`, the flag becomes false, which signals the sending thread to stop. When it calls `onStartSend()`, the flag becomes true and a new detached thread starts running the send loop.

```cpp
void onStopSend() override {
    running_ = false;  // Signal thread to stop
}

void onStartSend() override {
    running_ = true;   // Signal thread to start
    std::thread([this]() { SendLoop(); }).detach();
}
```